"Product development in the agentic era" is an article on claude.com written by Jess Yan, the product manager for Claude Managed Agents. In it she describes how she uses Managed Agents, Anthropic's suite of APIs for cloud-hosted agents, to unblock herself and to free up time for the craft of product management. She sets out to explain how the product changed the way she works and to offer a few patterns that readers can borrow for their own workflows.